Whether an eval can be executed and whether its numbers can be believed are separate matters, and both get settled before tuning of a Claude-powered app begins. A developer might have a script that prints a score on demand while the harness behind it quietly misleads. The `/claude-api hillclimb` flow gives each matter its own gate: existence of a runnable eval is Step 0, and proof that the eval can be climbed is Step 0.5. The improvement loop waits for both.